**Getting a second agent to flag what a session overlooks**

To have a side agent point out things that either you or Claude could miss during a Claude Code session, enable a built-in plugin:

```
/plugin enable cc-plugin-you-should-know@builtin
```

Two conditions apply: the session has to be first-party, and telemetry has to be on. The feature that this command enables is called "You should know". Claude Code 2.1.287 introduced it on October 1, 2026, as a built-in mod, alongside Claude Mods, which let plugins modify deeper behavior.